# Pull request description: upgrade two agents to Claude Sonnet 5.6

**What this changes.** Our UI-testing agent (Amazon Bedrock) and our planning agent (Claude API) move from Claude Sonnet 5.5 to Claude Sonnet 5.6.

**How the list was built.** Before touching any file, I gave Claude this prompt, which reports breakages and edits nothing:

```text
/claude-api list what breaks moving to claude-sonnet-5-6. Don’t edit code.
```

Because the UI-testing agent runs on a cloud platform, I also checked Bedrock's model ID and setup first, as anyone deploying through a cloud platform should.

**UI-testing agent.** It used the `computer_20251124` computer use tool. Claude Sonnet 5.5 accepts that tool on Amazon Bedrock, but Claude Sonnet 5.6 responds to it with a 400 error. This PR adopts the `computer_toolset_20260801` toolset and updates the agent loop to go with it.

**Planning agent.** It uses the advisor tool, which is in beta, with Claude Sonnet 5.5 as the advisor. That pairing is a 400 error once Claude Sonnet 5.6 handles the request. The advisor is now Claude Sonnet 5.6, which is among the supported choices.

**Rollout note for reviewers.** Any fix that alters a request's tools is enabled only for conversations that start after deployment. The API checks each thinking block that is sent back against the system prompt, tools, and messages ahead of it. Swapping tools partway through a conversation fails that check, and a Claude Sonnet 5.6 Messages API request that fails it gets a "bound to a different conversation" 400 error by default.